**Default effort per model in the Claude API**

The default effort is the level a Claude API request uses when it sets no `output_config.effort`. Claude Opus 5 defaults to `high`. Claude Opus 5.6, Claude Sonnet 5.6 and Claude Opus 5.5 default to `medium`, one step lower on the scale of `low`, `medium`, `high`, `xhigh` and `max`. On those three models, a request that should run at `high` has to say so by including `output_config: { effort: "high" }`.